**Troubleshooting: my Claude API program used a different credential than I expected**

*Symptom.* You signed in with `ant auth login`, the sign-in command of the `ant` CLI, but your quickstart program isn't using that sign-in. The code gives no clue, because it contains no key.

*Why the code is silent.* The quickstarts create the client with no key argument:

- Java: `AnthropicOkHttpClient.fromEnv()`
- PHP: `new Client()`
- Ruby: `Anthropic::Client.new`
- Rust: `Client::from_env()?`

The Anthropic SDKs pick up `ANTHROPIC_API_KEY` on their own. They use the CLI sign-in only when that variable isn't set.

*Check 1: a leftover variable.* An earlier `export ANTHROPIC_API_KEY="sk-ant-..."` in the same shell session takes priority over the sign-in. Remove the variable if you want the CLI credentials to apply.

*Check 2: a new shell.* In the opposite case, you meant to use the key, but `export` sets it for the current shell session only. Set it in the shell from which you launch the program.

*Check 3: WSL.* If you signed in with the CLI inside Windows Subsystem for Linux, run your code there as well so that it finds the sign-in.

*Retest.* Launch again with the command for your project. Java uses `gradle run` under Gradle or `mvn compile exec:java -Dexec.mainClass=QuickStart` under Maven. PHP uses `php quickstart.php`, Ruby uses `bundle exec ruby quickstart.rb`, and Rust uses `cargo run`.

*Rust detail.* Both `Client::from_env()?` and `client.messages().create(params).await?` end in `?`. A failure in either one is returned from `async fn main() -> anthropic::Result<()>` before the closing `Ok(())` is reached.